**What's the actual difference between leaving `ENABLE_TOOL_SEARCH` alone, setting it to `true`, and setting it to `false` in Claude Code?**

The variable governs tool search, which holds MCP tool definitions back until Claude needs them. Unset and `true` both defer MCP tools for loading on demand, and they share the same fallbacks. Under either, tools load upfront in three cases:

- Models earlier than Claude Opus 4 and Claude Sonnet 4
- Google Cloud Agent Platform models earlier than Opus 4.5, Sonnet 4.5, and Haiku 4.5
- Microsoft Foundry deployments hosted on Azure

So `true` doesn't force deferral in those cases. The value `false` does the opposite job: nothing is deferred, and Claude Code loads all MCP tools upfront.